# Questions Subagent Owners May Ask About the single-agent-loop-kit Audit

**What does the audit change?** Nothing in the code. Step 0 of the skill in Anthropic's single-agent-loop-kit (`skill/steps/00-audit.md` in anthropics/single-agent-loop-kit) has Claude find each agent, write down what it is and give it a verdict.

**Our team owns this subagent. Does it stay separate?** Ownership by a different team inside the company is not a reason. That ownership moves to the skill and its eval.

**What about its distinct persona?** The kit's position is that one agent should have one voice.

**The prompt is long and the tool list is large. Does that matter?** Neither earns a separate context. A skill's body is loaded only when needed, and tool search loads tool definitions on demand.

**Its steps always run in a fixed order.** The kit treats fixed steps as a workflow, which is plain code. The verdict is `fold`, meaning absorption into the main agent: the fixed part goes inside a tool, and anything needing judgment goes in a skill.

**What does earn a separate context?** One of three conditions, shown with a number or code line. The subagent reads far more than the main agent needs afterwards; or it does parallel or independent work, such as fresh contexts exploring separately or one checking another's work without seeing how it was produced; or there is tool overload or conflict that skills cannot fix, where the main agent measurably picks wrong tools with everything loaded or instructions truly contradict.

**When does the full handoff survive?** Under the `keep` verdict, which the kit describes as rare. It covers only a subagent that must exchange several messages with the user itself, or one controlled by an outside party such as another company, a contract or a regulator.